**Q: My Zoom Video SDK app shows two participants at 720p with no trouble, but the third one throws `Errors_Wrong_Usage`. What am I doing wrong?**

You are hitting a concurrency cap. The HD Video Resolution guide in the partner-built Zoom plugin, from Anthropic's knowledge-work-plugins repository, says the Zoom Video SDK enforces strict limits on how many HD streams can run at once. At 720p the maximum is 2 streams, and attempting a third results in `Errors_Wrong_Usage`, which matches what you see. The limit at 1080p is tighter still: only one 1080p video can be rendered at a time. To stay within these limits, keep 720p for at most two participants and show the others at a lower resolution.